**Q: What format do the allowed addresses come back in when I fetch my Claude organization's IP allowlist? Is it IPv4 only?**

They come back in `ip_ranges`, an array of strings in CIDR notation, meaning an address followed by a prefix length. Anthropic's example response for the beta endpoint `GET /v1/organizations/ip_allowlist` has one IPv4 range and one IPv6 range, so your parser should handle both:

```json
"ip_ranges": [
  "192.0.2.0/24",
  "2001:db8::/48"
]
```

The entries are sorted by their text. That is an ordering of the strings, so don't read it as numeric address order or as the sequence in which ranges were added.